# Can You Measure Active Time from Workflow Run Status Events?

A team using Claude Managed Agents (beta) wants to chart how long each dynamic workflow run spends executing, as opposed to paused. The raw material is three status events: `workflow_run.status_running` for executing, `workflow_run.status_idle` for paused, and `workflow_run.status_ended` for finished. The first two name the run by `workflow_run_id`, and the third adds a `result`.

A single start-to-end subtraction overcounts when the session budget pauses a run. That pause is reported as idle, and each resume after it sends the running event again, so one run can have several active intervals. This TypeScript sketch sums them using the client's own clock:

```typescript
const since = new Map<string, number>();
const activeMs = new Map<string, number>();

function track(type: string, runId: string, now: number) {
  if (type === "workflow_run.status_running") {
    if (!since.has(runId)) since.set(runId, now);
  } else if (
    type === "workflow_run.status_idle" ||
    type === "workflow_run.status_ended"
  ) {
    const start = since.get(runId);
    if (start !== undefined) {
      activeMs.set(runId, (activeMs.get(runId) ?? 0) + now - start);
      since.delete(runId);
    }
  }
}
```

The total is an estimate once an interrupt is involved. A pause after an interrupt might send no idle event, which leaves paused time counted as active. A resume after an interrupt might send no running event, which leaves active time uncounted. The two guards in the code tolerate unpaired events, but they cannot recover the missing boundaries.

Splitting paused time by cause is also out of reach with these events alone. The paused state is named `idle`, and its event doesn't say whether the budget or something else produced it.